**Q: I'm fairly new to this and built my first agent with LangChain. I believe AgentMail has something for adding email tools to frameworks like that. Does it?**

It does. The AgentMail plugin in the Claude marketplace includes `agentmail-toolkit`, a component that adds AgentMail tools to agent frameworks by way of the AgentMail Toolkit, in TypeScript or Python. LangChain is one of the targets it is meant for. The others listed are Vercel AI SDK, OpenAI Agents SDK, LiveKit Agents and MCP adapters. AgentMail itself gives an agent its own email address, and `agentmail-toolkit` is the component for bringing AgentMail tools into your LangChain agent.